**Q: If my Xero bank feed has unmatched lines, month-end-prep reports them as bookkeeping errors, correct?**

No. The month-end-prep skill in Anthropic's Small Business plugin tells Claude not to present an unreconciled line as an error. It is work not yet done, and the owner may have a reason, such as a payout not yet split or a supplier bill not yet entered. Step 2 of the close reports the count and the amount, in a form like this:

```
Unreconciled bank lines:   14 lines, AUD 6,240 across 2 accounts
```

It then lists the lines for the owner to reconcile in Xero before the close advances. The "Needs attention" row in the Step 6 summary block carries the same count.